Priya runs communications for a small housing charity. She has a spreadsheet of rents by neighbourhood and wants a chart that visitors can explore and that she can change herself next month. She already talks to Claude about her reports and wonders whether it can make such a chart for her.

The plugin that fits is the Flourish Connector. In the Claude marketplace it is listed simply as "Flourish", at claude.com/marketplace/plugins/flourish-studio, under the tagline "Turn data into interactive charts you can edit". Its listing says that the connector turns Claude into a chart-making assistant for real Flourish projects, so the chart it makes is created in her Flourish account. Priya can find the plugin on that marketplace page, which carries an "Add to Claude" link.